**Which September 1, 2026 models write up to 128k tokens?**

A developer sizing a task may need room for up to 128k output tokens and a context window of 1M tokens that comes by default. Two models released on September 1, 2026 met both figures, and each paired them with always-on adaptive thinking. They were Claude Fable 5.1 and, for Project Glasswing participants, Claude Mythos 5.1.